Before implementing a call to the Zoom Accounts API, a developer should look up the exact scopes on that operation's page in the Zoom API Hub. The reason is that Zoom defines scope names operation by operation, and the names are frequently granular. This advice comes from the notes in `references/accounts.md`, the Accounts endpoint inventory of the partner-built Zoom plugin for Claude in Anthropic's anthropics/knowledge-work-plugins repository.